Provisional figures and repeatedly proposed fixes in `data-consolidate`, `morning-plant-pulse` and `daily-production-report` indicate that no approved normalizations are recorded. A bid/no-bid from `customer-inquiry-intake` that declares itself constraint-free points to a missing capability profile. Supplier candidates taken only from ERP vendors and flagged as not confirmed approved, or part-record clauses marked unverified, show that `supplier-quote-request` has no approved suppliers or no standards and clauses to read. Each of these outcomes is prescribed by the degradation map in the Claude for Manufacturing plugin's config profile.